**Remote Control defaults: `remoteControlAtStartup` and `disableRemoteControl`**

Remote Control in Claude Code was changed in version 2.1.339 (December 7, 2026) to ask in the terminal before it turns on by default. Admins kept the ability to turn it on, using `remoteControlAtStartup` in MDM (device management) or in `managed-settings.json`. That version also changed how the `disableRemoteControl` setting is read. Where Remote Control is off as a result, take this entry out of your settings files to restore it:

```
disableRemoteControl: true
```